**Our agent has about 90 tools and we'd love strict tool use on all of them. Which Sonnet model can take that many in one request?**

Claude Sonnet 5.6 can. It accepts up to 256 strict tools in a request, so 90 fits. Claude Sonnet 5.5 allows only 20, which puts your tool set well over its limit. The higher count is part of the higher schema complexity limits on Claude Sonnet 5.6.

Review your schemas before you move. With strict tool use or structured outputs, Claude Sonnet 5.6 returns a 400 error for most keywords that aren't part of JSON Schema, such as `nullable`, even where Claude Sonnet 5.5 accepts them.